Beatriz runs a hobby Model Context Protocol (MCP) server that occasionally asks the client's model for text without any user action. It still works in her setup, so she is tempted to leave it alone and assume it always will.

SEP-2260, a Standards Track MCP proposal created 2026-02-16 and now Final, was written partly for people like her. It was intended as public notice of the request-association change, ahead of future MCP protocol versions that will not be compatible with standalone server-initiated requests. The change requires `roots/list`, `sampling/createMessage` and `elicitation/create` to be associated with an originating client request, for example during `tools/call`, `resources/read` or `prompts/get` processing. Beatriz should move her sampling call, the request for LLM assistance, into a handler for such a client request. The current MCP specification and its changelog show what changed after finalization.